A bash script that needs several settings of a Claude Code plugin, such as `enabled`, `mode` and `max_size`, can collect them in a single pass over the YAML frontmatter. The loop is `while IFS=': ' read -r key value; do ... done <<< "$FRONTMATTER"`, where `FRONTMATTER` holds the fields taken from `.claude/plugin-name.local.md`. Inside it, `value=$(echo "$value" | sed 's/^"\(.*\)"$/\1/')` removes quotes if present, and `case "$key"` routes each value to a variable like `ENABLED`, `MODE` or `MAX_SIZE`. The parsing reference of plugin-dev's plugin-settings skill calls this pattern "Multiple Fields at Once".